# Annotated log: five failed requests in a linked billing app

The lines below come from an app's own log format. The app calls the Claude API with linked billing, a beta feature that charges requests to a customer's Claude organization, linked to one of the app's user profiles. `operator` means the app's operator service account, and `token` means a customer's OAuth access token.

```
1  operator  400  user_profile_required  profile_header=absent
2  operator  400  invalid_request_error  profile_header=truncated
3  operator  400  invalid_request_error  bill_to=misspelled
4  token(A)  400  invalid_request_error  profile=B
5  token(A)  401  authentication_error   message_mentions=revoked
```

**Lines 1 and 2** both set `bill_to: "user_profile"` and both concern the `anthropic-user-profile-id` header. Leaving it out earns a named code. A malformed ID, or one outside the organization's user profiles, returns only the error type with no code. Each needs the customer's real profile ID.

**Line 3** has an invalid field in `billing_policy`. A missing field fails the same way, with no code, until `billing_policy` is corrected.

**Line 4** mixed up customers. A customer's token may name only that customer's profile, and this refusal also has no code.

**Line 5** came just after a token refresh, which revokes the previous token. "Revoked" alone doesn't show that the customer's connection ended. Expiry and outright revocation give this 401 as well.

All five call for a change to the request or the token. A 503 `overloaded_error` is different: retry it with backoff, waiting at least as long as `retry-after` if the header is present. The Claude API didn't serve or bill that request, because it couldn't confirm that the customer can be billed. When no customer is billed, the cause is that the app organization's billing settings couldn't be read.